**We deploy one app with different Bedrock routing per market: US, EU, Japan, Australia. Which Claude models won't force a different model in one of them?**

Eight models take all five inference profile prefixes (`global`, `us`, `eu`, `jp`, `au`) on Amazon Bedrock. The prefix goes before the base ID with a period and sets where AWS routes the request.

- Claude Opus 5.5: `anthropic.claude-opus-5-5`
- Claude Opus 4.8: `anthropic.claude-opus-4-8`
- Claude Opus 4.7: `anthropic.claude-opus-4-7`
- Claude Sonnet 5.5: `anthropic.claude-sonnet-5-5`
- Claude Sonnet 4.6: `anthropic.claude-sonnet-4-6`
- Claude Sonnet 4.5 (deprecated): `anthropic.claude-sonnet-4-5-20250929-v1:0`
- Claude Haiku 5.5: `anthropic.claude-haiku-5-5`
- Claude Haiku 4.5: `anthropic.claude-haiku-4-5-20251001-v1:0`

For example, `au.anthropic.claude-haiku-5-5` calls Claude Haiku 5.5 with the `au` prefix. AWS adds prefixes over time, and its Anthropic model cards list the regions where each ID works.